**Can I get Claude to add a new hire to our Teams team and adjust the channel permissions?**

The Microsoft 365 connector can't do that. Its write access to Teams is limited to messaging: Claude can send a chat message, post or reply in a channel, or start a new chat. Teams settings, memberships, and permissions are outside what it can modify, so adding the person and changing permissions have to be done another way. Claude could, however, post a welcome note in the channel. For work or school accounts, every write tool, including these messaging tools, requires an admin to enable it first.